A fishing-charter booking assistant's setup code skips straight from registering an Amazon S3 bucket to linking it with a workspace, and the Admin API answers `storage_not_attachable`.

In the Enterprise Frontier Safeguards (EFS) beta, an External Storage is Anthropic's record of a customer-owned bucket. This code means that the bucket isn't activated, or that `external_storage_id` doesn't name External Storage in the organization. Correct the ID or activate the bucket, shown here with the Python SDK, then resend the attach:

```python
import anthropic

client = anthropic.Anthropic()

storage = client.beta.organization.external_storage.activate(
    "estrg_01SDCCSbTxrXDpWc1phhtcfK"
)

print(f"status: {storage.status.type}")
```

A status of `available` means the bucket is ready to attach. If the error's `message` gives some other reason, contact the Anthropic account team.

A related code, `storage_profile_mismatch`, appears because bucket and workspace must have the same user profile, or both have none. Its `message` says what to do.